**The Admin API for a Claude Desktop configuration**

The Admin API exposes a Claude Desktop deployment's configuration as a single JSON document. It is the same configuration that an administrator edits in the Enterprise Admin Console. The document is read from and written to the endpoint `https://api.anthropic.com/v1/organizations/desktop_config`. Because the whole configuration is one file, an administrator can commit it to version control and have a pipeline apply it instead of editing it by hand in the console.